**The `types` filter on `sessions.events.list`**

`types` is a filter accepted by `client.beta.sessions.events.list`, the Python SDK method that lists past events of a Claude Managed Agents (beta) session. It takes a list of event type strings and limits the result to events of those types. The example below returns only `agent.tool_use` and `agent.tool_result` events from the session's history.

```python
events = client.beta.sessions.events.list(
    session.id,
    types=["agent.tool_use", "agent.tool_result"],
)
for event in events.data:
    print(f"[{event.type}] {event.processed_at}")
```